**Prompt review: a document digest assistant on Claude Fable 5.1**

Submitted system prompt for the Claude API:

```text
Summarize the documents you retrieve with search_archive.
Never use bullet points, headers, or bold.
```

**Comment on line 2.** This reads like a rule written for earlier models, which overused bullets and bold in chat. Claude Fable 5.1 already uses bold less and is less likely to produce headers, lists or quotation marks. Remove the line, or state when formatting is appropriate:

```text
Use lists and bullet points when asked to, or when the content is multifaceted enough that they help with clarity. If the person explicitly requests minimal formatting, always format your responses without bullet points, headers, lists, or bold emphasis, as requested. In conversational, personal, or emotional exchanges, keep to plain prose.
```

**Comment on line 1.** Nothing here addresses quotation. When summarizing, Claude Fable 5.1 is more likely than Claude Fable 5 to reproduce passages of a document without marking them as quotes. Add one complete example of a correct answer to the system prompt, made of a request, a response and a sentence on why the response is right:

```text
<example>
<user>compare what the two library reports say about weekend hours</user>
<response>
[search_archive: library reports weekend hours]
Both reports find that Saturday visits rose. The first credits longer opening times, while the second points to new programs and calls the hours change "secondary."
</response>
<rationale>CORRECT: The findings are reworded in indirect speech, and the one borrowed phrase is marked as a quotation.</rationale>
</example>
```

The bracketed line carries this app's own tool name, `search_archive`, in place of a placeholder like `[web_search: ...]`. That way the model reads it as templated tool output and not as literal text to emit.